**If I give Claude a folder of background files, who maintains them, and does Claude go through the whole lot every time we talk?**

Both of you write the files: you can add to the folder, and so can Claude. As for reading, Claude opens a file when the task at hand needs it. A file on your methods, for example, gets read for work that calls for it and is otherwise left alone.

A Claude project is the exception. When your folder of context files is a Claude project, Claude can read all of the files in every chat. The other two places such a folder can live, a connected third-party cloud drive or a folder on your computer, follow the read-when-needed pattern.